**Briefing: the Prefect plugin in the Claude marketplace**

The Claude marketplace lists a plugin called Prefect under the tagline "Inspect Prefect workflows." It connects Claude to Prefect Cloud so that workflows there can be inspected. The listing is at claude.com/marketplace/plugins/prefect and carries an "Add to Claude" button.

*What it is for.* Besides inspecting workflows, the listing names three kinds of work:

- Diagnosing Prefect runs that have failed, are late, or are stuck.
- Reviewing the health of workspaces and workers.
- Searching current Prefect documentation and release notes.

*The limit on its tools.* One condition covers all of this work, and the listing states it in a single sentence: "The hosted tools are read-only." Read-only means the tools retrieve information from Prefect and do not change it. Claude can use them to look into why a run is stuck, but the hosted tools do not alter the run or anything else in the workspace.

*Documentation access.* Two of the plugin's tools serve the documentation side of its job. One is `docs_search_prefect` and the other is `docs_get_release_notes`. Together they cover searching current Prefect documentation and release notes, so the same plugin that inspects a failed run in Prefect Cloud also provides a way to look up what Prefect currently publishes in its docs and release notes.